The S&P Global tear-sheet skill, part of Anthropic's anthropics/financial-services repository, labels fiscal years with the actual year, such as FY2022, FY2023 and FY2024. Relative labels like FY-2 or FY-1 are never used. Negative values appear in parentheses, as in (2.3%), and percentages on the company tear sheet are shown to one decimal place.